If a custom role in a Claude Enterprise organization gives a member access to an administrative area like billing, the member has that access, and no organization-wide toggle or personal setting stands in the way. Capabilities behave differently, because they pass through a four-level precedence chain in which the most restrictive level wins. The grants that are exempt from this chain are called admin permissions.